**`<name>@synced` plugins**

`<name>@synced` is the id Claude Code gives a plugin that was turned on for your claude.ai account, whether you enabled it or your organization enabled it for its members. Such a plugin has no marketplace and no install record, and it loads next to the plugins you install from marketplaces. Synced plugins load in Cowork sessions, in cloud sessions, and in terminal sessions where you sign in with your claude.ai account.